A platform engineer new to a team opens a stream of sandbox logs and finds terse lines full of brackets. She wants to know what each part tells her.

The team runs the openshell-policy reference, found at `managed-agents/self-hosted-sandboxes/openshell-policy` in the anthropics/claude-quickstarts repository, which puts each Claude Managed Agents session's tools in an NVIDIA OpenShell sandbox. Every sandbox's supervisor streams its decisions to the gateway as OCSF events, written in OpenShell's one-line shorthand:

```
NET:OPEN [INFO] ALLOWED /usr/bin/curl(58) -> example.com:443 [policy:curl_example_com_get engine:opa]
HTTP:GET [INFO] ALLOWED GET http://example.com/ [policy:curl_example_com_get engine:l7]
```

The first line records a connection: the binary with its process id, then the host and port. The second records an HTTP request by method and URL. Both end in a token that names the policy rule, here `curl_example_com_get`, and the engine.